**I allowlisted my team's group chat ID in my Claude Code channel. That counts as gating, doesn't it?**

It's the wrong identity to check. A channel is an MCP server that pushes messages into a Claude Code session, and its gate should look at who sent a message, not where it was sent. In a group chat the sender ID and the room ID differ. If you gate on the room, anyone in that allowlisted group can inject messages into your session.

Fill the allowlist with sender IDs and test something like `message.from.id` rather than `message.chat.id`. In TypeScript, where `allowed` is your `Set` of sender IDs:

```ts
if (!allowed.has(message.from.id)) {  // sender, not room
  return  // drop silently
}
```

Run this before `mcp.notification()`. Channels are in research preview, and Team and Enterprise organizations must enable them explicitly.